**Doesn't publishing to a marketplace remove the need for the dev flag?**

*I've shipped Claude Code plugins before. I published my custom channel to our marketplace and expected to drop `--dangerously-load-development-channels`. Why would I still need it?*

Being in a marketplace and being approved are separate things. Channels, the MCP servers that push events into a Claude Code session, have an approved allowlist, and by default it consists of the channel plugins in `claude-plugins-official`. Your own marketplace's channel isn't among them, so it still needs `--dangerously-load-development-channels` to run.

An admin can put your plugin in the organization's `allowedChannelPlugins` list; be aware that this list takes the place of the default Anthropic one. Channels remain in research preview, and Team and Enterprise organizations must explicitly enable them.